A fleet manager at a regional trucking company spends part of each morning copying fuel prices from several websites into a chat with Claude. She would rather have Claude reach current energy prices directly and wonders whether anything built for that can be added to it.

The Claude marketplace on claude.com lists a plugin named "OilPriceAPI — Oil, Gas & Commodity Prices". Its listing calls it "The energy commodity MCP server," meaning a server that gives Claude tools to call, and says that it provides real-time oil, gas and commodity prices. That matches her need, since diesel and gasoline are among the live prices the listing names. To get it, she opens the plugin's page at claude.com/marketplace/plugins/oilpriceapi-oil-gas-commodity-prices and selects "Add to Claude," which opens in a new tab.